In the Claude marketplace, the Verified developer tier marks plugins whose developers have had their identity verified by Anthropic. One plugin that carries this tier is the paid advertising skill bundle made by Automations.app, which appears in both the Marketing and APIs categories under the name PPC & Paid Media Skills - Automations.app.